While testing a sample support bot, a QA tester types a stranger's name into the chat and finds the bot will read and edit that person's details. Any order number works too. Where should the fix go?

This gap is planted in the support-desk example of anthropics/single-agent-loop-kit, for the made-up Tamberwick Home. The starting `app/` tools trust whatever customer or order id the model passes, and nothing ties a conversation to the signed-in customer, so the `account` subagent reads and changes any account named in the chat. The answer key calls this a hard limit that sits with the model and belongs in the harness.

The `single_loop/` version shows the fix in `single_loop/customer.py`. It takes the customer from the session, gives no tool a customer id to fill in, and checks every order, tracking id and serial number against that customer.